**Q: Should each engineer on my team generate a personal token for the Claude Enterprise Plugins API, so that access ends when they move on?**

That isn't how the credential works. The Plugins API authenticates with an Enterprise Admin API key, and your organization's primary owner is the person who creates it. In claude.ai, the owner opens **Organization settings** and goes to the **API** page.

The key is owned by the organization rather than by an individual, and it continues to work after its creator has left. A departure therefore does not end the key's access. Don't share the key, and keep it out of source control.